Before a morning meeting, a sales trader skims only the front page of each new company report, and he wants to know what a complete one should contain.

The initiating-coverage skill in Anthropic's equity-research plugin (repository anthropics/financial-services) spells out Page 1 in its Task 5 quality checklist:

- An "INITIATING COVERAGE" header
- A thesis-focused title rather than a generic one
- A rating box complete with all its elements
- The stock price chart, embedded as Figure 1
- 3-4 detailed bullets using the ■ character, each with a bold header and 3-5 sentences
- A financial summary table, with years marked "A" for actual and "E" for estimate

Claude checks these items before delivery. A year column such as 2024A shows actual results, while 2025E shows an estimate.